**Why does Claude Opus 5 reject `{"type": "disabled"}` on some of my calls and accept it on others?**

Compare the effort level on those calls. In the Claude API, effort is set with `output_config.effort`, and Claude Opus 5 allows thinking to be disabled only when effort is `high` or lower. That covers `low`, `medium` and `high`. Combining disabled thinking with `xhigh` or `max` returns a 400. In Python SDK argument form, for Claude Opus 5:

```python
# accepted
thinking={"type": "disabled"}, output_config={"effort": "high"}

# returns a 400
thinking={"type": "disabled"}, output_config={"effort": "max"}
```

To clear the error, either bring effort down to `high` or below, or keep `xhigh`/`max` and leave thinking on.